**Picking a stand-in when an Opus request is declined**

`claude-opus-4-8` can take over a refused request from Claude Opus 5, Claude Opus 5.5 or Claude Opus 5.6, and for Claude Opus 5 it is the sole option. `claude-opus-5` is also available behind Claude Opus 5.5 and Claude Opus 5.6. `claude-opus-5-5` is available only behind Claude Opus 5.6. Claude Platform calls these the permitted fallback models, and it requires one of them for `fallbacks` list entries and for retries that redeem fallback credit.